**Can I call the httpx alias right before creating my Anthropic client?**

*Our tracing patches `httpx`, and Claude calls are absent from it. Someone mentioned an alias function. I'd like to tuck it into the module that builds the client so it only touches that code.*

Neither the placement nor the scoping works that way. The Anthropic Python SDK sends requests with `httpx2`, a fork of `httpx`, so tools like OpenTelemetry's `HTTPXClientInstrumentor` and Sentry's `httpx` integration don't see them by default. The fix is `httpx2.alias_httpx()`, called once at startup and before anything imports `httpx`:

```python
# first lines of your entry point
import httpx2

httpx2.alias_httpx()
```

Its effect covers the entire process: from then on, `import httpx` resolves to `httpx2` everywhere, not only in your client module.